**Q: I gather a second agent double-checks the Claude Security plugin's config findings. Presumably it reviews the first agent's trace?**

A: It never sees the trace. In the configuration interaction audit, stage 3 of the attack-surface-analysis skill in the Claude Security plugin for Claude Code, every finding in both classes (implicit disabling and inconsistent combinations) goes to a clean agent for adversarial validation. That agent receives the exact option names and values, the claimed joint effect and the affected enforcement point, without the auditor's trace or notes.

Only confirmed findings enter the report and the counts, while refuted and unresolved items are recorded separately. Byproducts flagged to the user, such as an undocumented single-option disable or a likely vulnerability, go to a clean agent too.